A more scalable and responsive Claude support chatbot can come from choosing context per query. The application looks up the information relevant to what the customer just asked and leaves the rest out of the prompt. That dynamic lookup relies on first converting the information into vector representations, which is the job of embedding models such as those from Voyage AI by MongoDB. The overall approach is Retrieval Augmented Generation (RAG).